Two goals shape how pods are assigned when a Python Claude Agent SDK agent runs on Kubernetes: giving every conversation a separate blast radius, and starting new sessions without cold-start latency. The Claude Cookbook recipe "Hosting your agent" meets the first in its Kubernetes tier by sending requests from the gateway through Redis to a pod, a design called pod-per-session routing. It meets the second by holding pre-warmed pods ready, which it calls a standby pool.